Reporting only the packages that were added or changed since last night requires the complete inventory seen on the previous pass, and the previous reply held just a small part of it. Passing that inventory forward by hand would mean serializing everything the reviewer observed. For a scheduled job with this shape, the Claude Cookbook's reviewer recipe chooses a resumed session, which the Claude Agent SDK for Python provides through `ClaudeAgentOptions(resume=...)`.